**Check first, select second**

Two steps bring a workspace's Transcripts and Safety Cases into a bucket that you own. You verify that the bucket is able to receive them, and after that you pick it for the workspace. One selection covers both kinds of file, so you can't take Safety Cases while leaving Transcripts out, or the reverse, and you can't give each kind a separate bucket. The feature behind this is customer-owned storage, part of Enterprise Frontier Safeguards (EFS), which is in beta and available under your agreement with Anthropic.